Attributing a tool call to a particular agent in Claude Code's beta OpenTelemetry traces starts on the `claude_code.tool` span. A call by a subagent or teammate has an `agent_id`; a main-session call has none. When another agent, not the main session, spawned the caller, `parent_agent_id` names that spawner. Agents that a Workflow tool run spawned show a `wf_`-prefixed identifier in `workflow.run_id`, which other agents lack. If the workflow's name reads `custom`, a user authored it and `OTEL_LOG_TOOL_DETAILS` isn't set; setting that variable puts the real name in `workflow.name`.